**Developers keep being asked to trust the gateway again**

An operator running several replicas of a Claude apps gateway may hear that Claude Code asks developers over and over to approve the gateway's certificate. That recurring question is the trust prompt, and the repetition points to a TLS certificate that changes from replica to replica or from request to request. Putting one stable certificate on the ingress resolves it. So does ending TLS at a single point, with plain HTTP used internally to reach the replicas.